**Where `InputRequiredResult` is allowed (MCP 2026-07-28)**

`InputRequiredResult` is the result type that a Model Context Protocol (MCP) server returns when it needs more input before it can finish a client request. It belongs to the Multi Round-Trip Requests (MRTR) pattern of the 2026-07-28 specification. Servers MAY send it in response to exactly three client requests: `prompts/get`, `resources/read` and `tools/call`. For every other client request, the specification says that servers MUST NOT answer with an `InputRequiredResult`.